**Q: Claude and I just spent ages brainstorming a trip. I assume I have to copy all of it into Trello by hand, since the connector can only look at boards that already exist?**

No, the Trello connector on Claude can create new content as well. One of the uses named in its Claude marketplace listing is to capture and organize new ideas into an actionable plan, and the example given is very close to your situation:

"Create a Trello board for the Italy travel plan we just discussed."

The prompt refers back to a plan already worked out in the conversation and asks Claude to turn it into a Trello board. With the connector configured, you can make the same kind of request about your own trip instead of retyping it.